**`configs.write` in the `anthropic_beta_agent` data source**

`tools.agent_toolset_20260401.configs.write` is a nested block of `anthropic_beta_agent`, the data source with which the Anthropic Terraform provider (public beta) retrieves a Managed Agents agent. The block has two attributes, and both are read-only. The first, `enabled`, is a Boolean. The second, `permission_policy`, is an Attributes block described as the "Permission policy for tool execution."

```
tools.agent_toolset_20260401.configs.write
  enabled            (Boolean)
  permission_policy  (Attributes)
```